The Zoom Commerce Quote API has six endpoints split between two granular OAuth scopes, as listed in the scopes reference of the Zoom plugin for Claude. `zoom_commerce:read:quote:admin` applies to getting all quotes for a Zoom partner and getting quote details by quote reference ID. `zoom_commerce:write:quote:admin` applies to creating a subscription quote, updating one, submitting one for provisioning, and previewing delta quote metrics and subscriptions in a quote.